An admin API key created in the Claude for Government organization admin portal is a read-only script credential limited to that single organization. It can't read across the organizations in a tenant. Two other kinds of key cover the wider cases. A tenant-wide key for the Compliance API reads audit events for every organization in the tenant, and a tenant usage key reads usage and estimated cost across the tenant's organizations.